Marking a single text block is not the only way to apply prompt caching from Java. A developer using the Claude Java SDK can also set cache control at the top level of a request, or on a tool definition. For the request level, the call goes on `MessageCreateParams.Builder`, and for a tool it goes on `Tool.builder()`. In both places the method is the same one that `TextBlockParam` uses: `.cacheControl(CacheControlEphemeral)`.

```java
// on MessageCreateParams.builder() or on Tool.builder():
.cacheControl(CacheControlEphemeral.builder().build())
```